**Q: New to this. How do I tell QuickDesign that all my video segments happen in the same place?**

Use what the QuickDesign skill calls a "setting pin". It is a line added at the end of a segment's prompt, and its job is location continuity across a multi-segment video. The form is:

```
"in the same exact setting throughout — <specific scene tokens>"
```

Replace the placeholder with specific words describing your scene. In the skill's narrative-arc reference, the pin works alongside the reference image, which locks the location aesthetic and lighting feel. Props and accessories are a separate matter: each segment's action description normally covers those, so the pin is concerned only with the location.